**OKX-Global-ATK-Simple: an introduction**

OKX-Global-ATK-Simple is a plugin in the Claude marketplace. Its listing carries an "Add to Claude" option and summarizes the plugin's scope as "Crypto markets, smart money, news and portfolio data."

The plugin is built around the OKX connector, which links Claude to the OKX exchange. The listing calls OKX "one of the largest crypto exchanges" and states that the connector's access is read-only. The capabilities it describes are therefore ways of looking at information: querying, exploring, screening, tracking, scanning, viewing and monitoring.

Market data is the first area the listing describes. The connector can query seven kinds of it:

- real-time prices
- order books
- candlesticks
- funding rates
- open interest
- mark/index prices
- 70+ technical indicators

Those queries run across five market types: spot, perpetual swaps, futures, options and tokenized stocks.

Alongside the numerical data, the connector covers written and scheduled information. It can scan news as well as posts on X, and it applies sentiment scoring to that scan. It can also show the macro economic calendar. A person using OKX-Global-ATK-Simple in Claude can thus look at candlesticks or funding rates and, through the same connector, check news sentiment and the macro calendar.